**Keeping an end-of-turn reminder from repeating**

Tomás wrote his own script that tells Claude to push whenever it finishes with a dirty working tree. He worries about what happens when the tree is still dirty the second time the script runs in the same turn.

His script is a Claude Code Stop hook, the hook that runs when Claude finishes responding. When Claude Code re-invokes a Stop hook after a block, it sets `stop_hook_active` to `true` in the JSON payload on stdin. The reference script for self-hosted runners (self-hosted environments are in public beta on Team and Enterprise plans) uses that as a re-entry guard, so it nudges only once per turn:

```sh
in=$(cat)
case "$in" in *'"stop_hook_active":true'*) exit 0 ;; esac
```

The match depends on Claude Code emitting compact JSON, with no space after the colon. If Tomás needs a check that tolerates whitespace, he should parse the payload with jq instead.